At a robotics lab, the habit is to request a fresh one-day installation credential whenever someone rebuilds the link from Claude to the test-rig tools. Nobody cleans up afterward, on the theory that credentials that have run out disappear by themselves. The pile has reached 19.

In Claude Enterprise, an MCP tunnel's token maximums are 20 connect tokens and 20 setup tokens. A connect token lets a tunnel client connect and receive requests, and a setup token lets the setup component add, view, and revoke certificate authorities. Each token counts until it's revoked, even after it expires, so all 19 setup tokens still take up space.

An Owner revokes a setup token after setup. Making that the last step of every rebuild, and revoking the old tokens now, keeps the lab under 20.